**Q: What am I supposed to pass to `.refresh(...)` when creating an MCP OAuth credential for Claude Managed Agents with the Java SDK? A checklist would help.**

Pass a `BetaManagedAgentsMcpOAuthRefreshParams`, which carries the token-refresh settings of a new credential in a vault, the beta store for MCP server credentials. Anthropic's Slack example fills in five values:

- `tokenEndpoint`, the OAuth token endpoint URL
- `clientId`, the OAuth client ID
- `scope`, one string with the scopes separated by spaces
- `refreshToken`, the refresh token
- the client secret, given through `clientSecretPostTokenEndpointAuth`

```java
var refresh = BetaManagedAgentsMcpOAuthRefreshParams.builder()
    .tokenEndpoint("https://slack.com/api/oauth.v2.access")
    .clientId("1234567890.0987654321")
    .scope("channels:read chat:write")
    .refreshToken("xoxe-1-...")
    .clientSecretPostTokenEndpointAuth("abc123...")
    .build();
```

The built object goes to `.refresh(refresh)` on `BetaManagedAgentsMcpOAuthCreateParams.builder()`. Rotating an existing credential uses a separate class, `BetaManagedAgentsMcpOAuthRefreshUpdateParams`.